Unnecessary generality appears among the anti-patterns in the presentation guide of Anthropic's math-olympiad skill, the faults that a fresh agent should flag and fix when it rewrites a verified proof. The guide defines it through a case: a result is proved for all n although the problem asks about n=3, and the general case "adds no insight, only indices". Both parts belong to the definition, since the fault lies in generality that brings extra indices and no added insight.